Typing "please continue" as a new `user` message won't restart a paused turn on a Claude API message thread (beta), because the API rejects it. The correct request continues from the paused response's `id` and carries an empty `messages` list. Should a 404 error come back, send a new create request holding the whole conversation, including the response that paused. These steps apply to responses with `stop_reason: "pause_turn"`. With Resumable Messages (beta) enabled on the request, different steps cover `pause_turn`, `max_tokens` and `server_timeout` stops.